# Quick Reference Card: Calling the Claude Tag Bundle Credential Endpoints

**Availability.** The Claude Tag API is a beta that only Claude Enterprise organizations can use. Its beta header value is `experimental-claude-tag-2026-10-21`.

**Authentication.** Send an Enterprise Admin API key together with the Claude Tag API headers.

**Base URL.** `https://api.anthropic.com/v1/organizations/claude_tag/bundles/{bundle_id}`

| To do this | Send | You get back |
| --- | --- | --- |
| Store a new credential | `POST /credentials` | The credential |
| See what the Bundle holds | `GET /credentials` | A paginated list |
| Inspect one credential | `GET /credentials/{credential_id}` | The credential |
| Change a credential | `POST /credentials/{credential_id}` | The updated credential |
| Remove a credential | `DELETE /credentials/{credential_id}` | Its ID, in `bundle_credential_id` |

Adding and updating share the `POST` method. The presence of a credential ID in the path is what makes a request an update.

**Reading the delete result in an SDK.** Java exposes the ID as `bundleCredentialId`, PHP as `bundleCredentialID`, and C# and Go as `BundleCredentialID`. The Bundle's own ID on a credential follows the same split: `bundleId`, `bundleID` and `BundleID`.

**Other field names.** Java and PHP use forms such as `displayName`, `allowedHosts`, `pathPrefixes`, `readOnly` and `lastUsedAt`. C# and Go use forms such as `DisplayName`, `AllowedHosts`, `Auth` and `ID`.

**Usage timestamp.** Each returned credential has `last_used_at`, in RFC 3339 format. Two cautions apply:

- It can lag behind the most recent use, so it isn't a live activity signal.
- It holds no time until the first use. The API returns `null`, which Python and Rust show as `None`, Ruby as `nil`, Java as `Optional.empty()` and Go as `time.Time{}`.